Omitting `mount_path` is allowed when a file is mounted in a Claude Managed Agents (beta) session. The field normally picks the file's location in the sandbox. Without it, the file is placed at `/mnt/session/uploads/<file_id>`, so its ID serves as its name there. A Python resource entry then needs only a type and a file ID:

```python
resources = [
    {"type": "file", "file_id": "file_ghi789"},
]
```

The uploaded file should still have a descriptive name so that the agent can identify it.